Importing `httpx` first and aliasing it afterwards fails. An application upgrading to the `anthropic` Python SDK 1.x, which uses the fork `httpx2`, gets a `RuntimeError` if anything has already loaded `httpx` or `httpcore` by the time the process-wide alias is requested. Moving the call to the first lines of the entry point fixes the order. Requesting the alias a second time simply does nothing. Both behaviors belong to `httpx2.alias_httpx()`.

```python
import httpx   # loaded too early
import httpx2

httpx2.alias_httpx()  # raises RuntimeError
```